An esports studio ships a coaching overlay that gives tips between rounds, and players dismiss any tip that arrives late. The studio can host on any major cloud and wants to know where quicker Claude responses can be had.

The feature is fast mode, and the choice of platform decides whether it exists. Both AWS routes are out: neither Amazon Bedrock nor Claude Platform on AWS supports it. Google Cloud Vertex AI offers fast mode only for Claude Fable 5.2 and Claude Mythos 5.2, plus Claude Opus 5.6 if the Fast Mode docs page lists that model there. Microsoft Foundry serves fast mode for Claude Opus 5.5 only hosted on Azure, through a separate deployment named `claude-opus-5-5-fast`.

A studio set on Claude Opus 5.5 can therefore use that Foundry deployment or the first-party Claude API, but not Vertex AI.